Military and Veteran Family Assistant, a connector in the Claude marketplace, can help with child care, schools and special education, jobs and training, food, kids' programs and more. Beyond naming programs for military and veteran families, it points users to where to start and explains how to reach each program.